**I administer one of our company's Claude organizations, and IT wants to turn on centralized management. My understanding is that my org still keeps its own member list and settings. Have I got that right?**

Yes. With Claude's centralized management, in beta as of November 5, 2026, each organization keeps its own members, roles, settings and organization-level security controls. What moves up to the parent organization, which represents your company across its Claude Enterprise and Claude Platform organizations, is a specific set of items: single sign-on, directory sync (SCIM), domain verification and groups. Those four are managed once in the parent's console at admin.claude.com.